The `k12-lesson-differentiation` skill in anthropics/k12-teacher-skills tells Claude what to say when it delivers lesson materials. Claude states in plain words what it made and where, with the links. It tells the teacher they can print after exporting to PDF, and it asks for any changes they want to make. The skill adds, "Don't talk about tools or formats."